Working examples of OpenTelemetry trace context passed through the Model Context Protocol (MCP) `_meta` field can be found in several projects: Envoy AI Gateway, Logfire, ToolHive, OpenInference's MCP instrumentation for Python and for TypeScript, and the instrumentation for the MCP C# SDK and the MCP Python SDK. All of these were named as existing implementations of the pattern in SEP-414, the MCP proposal on trace context propagation dated 2025-04-25.